Priya's dental practice pays its staff twice a month through QuickBooks Payroll. Before her first close with Claude, she asks how both pay dates will reach the comparison between wages paid and her books.

The month-end-prep skill in Anthropic's Small Business plugin draws them from two places in its payroll cross-check, Step 5a. For the most recent run, it tells Claude to use `qbo_payroll_get_company_last_payroll_run`. Earlier runs in the month come from the payroll summary export. When both of Priya's most recent pay dates fall in the month being closed, the call supplies the later one and the export supplies the earlier one.

The skill attaches a caution to this arrangement: "Confirm before the first close." Since this is Priya's first close, that confirmation should happen now. Only totals are pulled for the cross-check.